Capturing a website as video, adding captions or voiceovers, and producing audio-reactive visuals are among the jobs that HeyGen says one of its plugins handles. HeyGen's description in the Claude plugin marketplace on claude.com also names compositions, along with GSAP and runtime adapter animations. The plugin that HeyGen credits with this range is HyperFrames, and the listing states that these features are for HyperFrames.